**`ANTHROPIC_DEFAULT_OPUS_MODEL`, `ANTHROPIC_DEFAULT_SONNET_MODEL` and `ANTHROPIC_DEFAULT_HAIKU_MODEL` in Claude Code**

These three environment variables pin Claude Code's model aliases. An alias is a short name that Claude Code resolves to a model ID. `ANTHROPIC_DEFAULT_OPUS_MODEL` holds the ID behind `opus`, `ANTHROPIC_DEFAULT_SONNET_MODEL` holds the ID behind `sonnet`, and `ANTHROPIC_DEFAULT_HAIKU_MODEL` holds the ID behind `haiku`. Exported in a shell before launch, they last for that terminal session. The values below are placeholders for real model IDs.

```bash
export ANTHROPIC_DEFAULT_OPUS_MODEL="your-opus-model-id"
export ANTHROPIC_DEFAULT_SONNET_MODEL="your-sonnet-model-id"
export ANTHROPIC_DEFAULT_HAIKU_MODEL="your-haiku-model-id"
claude
```